# Hooks in Claude Code: commands that always run

A hook is a command that Claude Code runs at a specific point in its lifecycle. What sets hooks apart from other ways of steering Claude is that they are deterministic: when the chosen moment arrives, the command runs.

The contrast with CLAUDE.md, the file where a project keeps written instructions for Claude, makes this concrete. Suppose CLAUDE.md says to run Prettier after every file edit. Claude will do so most of the time, and occasionally it will not. A hook given the same job runs it every single time with no exceptions, so a step that must never be skipped belongs in a hook and not in a prompt.

Four uses come up often:

- formatting files automatically after they are edited
- logging every executed command for compliance
- blocking dangerous operations, such as changes to production files
- notifying yourself when Claude finishes a task

Hooks are defined by editing `settings.json` directly, and a definition has three parts. The event names the moment in the lifecycle. The matcher, which is optional, limits which tools the hook applies to. The command is what gets executed.

Not every event is tied to a tool call. `UserPromptSubmit` fires when you submit a prompt, before Claude has processed it. `Stop` fires once Claude finishes responding. `Notification` fires when Claude sends a notification. These are among the most common events, and Claude Code supports many more.